Kenji is a front-end developer whose designer sends him pictures of finished screens. He rebuilds each one by eye, and the screens often use elements that don't exist in the team's component library.

Anthropic addresses both ends of this by keeping work synced between Claude Design and Claude Code. At the start, this command pulls in the team's design system, its set of existing components:

```
/design-sync
```

Everything built in Claude Design then starts from those existing components.

At the other end comes the handoff. When a design is ready to become software, it can be handed off to Claude Code, which continues from the existing work instead of starting over from a screenshot. For Kenji, the design itself carries over into the coding stage.